# Worked example: computing the minimum SDK version for a Claude Managed Agents project

A team lists the features it plans to use through the Anthropic Python SDK and records the release that added support for each. The highest entry is the lowest version the project can pin.

```python
added_in = {
    "multiagents": (0, 100, 0),
    "self-hosted sandboxes": (0, 103, 0),
    "deployments": (0, 109, 0),
    "deployment webhook events": (0, 115, 0),
    "model effort": (0, 118, 0),
    "session budgets": (0, 121, 0),
}
print(max(added_in.values()))  # (0, 121, 0)
```

Tuples keep the comparison numeric. Each row traces to a dated release.

Multiagents were added on 2026-05-06 in 0.100.0, alongside outcomes, webhooks and vault validation. Self-hosted sandboxes and their helpers followed on 2026-05-19 in 0.103.0. Deployments shipped on 2026-06-09 in 0.109.0 with environment variable credentials.

Webhooks have two dates. General webhook support is from 0.100.0, while agent and deployment webhook events came on 2026-06-30 in 0.115.0. That release also added event delta streaming, agent overrides, reverse pagination and vault credential injection scoping. Model effort came on 2026-07-22 in 0.118.0 with initial session events and threads delta streaming.

Session budgets decide the result. They were added on 2026-08-07 in 0.121.0, which also brought support for the advisor tool, pinned inference location and skills auto-loading from GitHub.

Suppose the team later wants memory inside its self-hosted sandboxes, or the Managed Agents web search config. Both were added on 2026-08-19 in 0.125.0, so a new row of `(0, 125, 0)` raises the answer to 0.125.0.